**I used to drop in on the MCP Security Interest Group's office hours every other week. When is the next one?**

Those sessions have ended. On 2026-08-26, the Security Interest Group of the Model Context Protocol (MCP) community was restructured as a routing group, and its biweekly office hours were replaced with a monthly agenda-driven call and a digest. The change was recorded with a reference to a core maintainer meeting and GitHub discussion #3316 in the `modelcontextprotocol/modelcontextprotocol` repository. The call is a 45-minute forum, and you can add a topic when the facilitators post the call for agenda in `#security-ig` on Discord. The monthly digest summarizes routed items, open topics, and advisories.